# How to add a custom connector to your own Claude account

A custom connector links Claude to a remote Model Context Protocol (MCP) server that isn't in the Connectors Directory. All you need to add a third-party connector this way is the URL of its remote MCP server. These steps apply to the Free, Pro, Max, and Ultra plans, where the connector goes on your own account. Team and Enterprise plans support custom connectors too, through a different procedure in organization settings. On Free, the limit is one custom connector.

**Before you begin:** a custom connector opens a connection to an unverified service, and Claude can access that service and perform actions in it. Read the Security and privacy guidance for custom connectors first.

1. Open the Connectors directory at claude.ai/customize/connectors.
2. Select **Add**, then **Add custom connector**.
3. Enter the remote MCP server URL. If the dialog asks for a name, supply one. Click **Continue**.
4. If a **Name** field appears, check the name or type one. Review the sign-in settings and enter any credentials that the server needs.
5. Click **Add**.
6. If the connector shows **Connect**, click it, and sign in if the server asks you to.

**About step 4.** When Claude can read the server's settings, it selects them for you and labels the sign-in choice **Detected**. Leave those selections as they are. The exception is a server whose own documentation tells you to choose something else, in which case you follow the server's documentation.

Several steps are conditional: the name prompt, the **Detected** label, the **Connect** button and the sign-in request don't appear in every case.